**`ask` rules and `PreToolUse` hooks on `REPL` in Code Mode**

An `ask` permission rule or a `PreToolUse` hook on the `REPL` tool can be the reason you approve a piece of code in Claude Code's Code Mode. Code Mode is experimental and lets Claude write JavaScript that makes several tool calls in one step. If the session is in auto mode and you approved the code for either of these reasons, Claude Code can ask you about tool calls in that code, and about calls in earlier code that is still running.